**`CLAUDE_CODE_FORCE_SYNC_OUTPUT`**

`CLAUDE_CODE_FORCE_SYNC_OUTPUT=1` is an environment variable setting that force-enables synchronized output in Claude Code. It is meant for terminals that Claude Code's auto-detection misses, and the Emacs `eat` terminal is one example. Claude Code 2.1.129, released on May 6, 2026, added the variable.

```bash
export CLAUDE_CODE_FORCE_SYNC_OUTPUT=1
```